An analyst at a sequencing facility gets a request from a client who already removed adapters from their reads and wants to bypass the alignment step. She looks for switches that drop those two stages.

The reference page for nf-core/rnaseq 3.22.2 in the nextflow-development skill of Anthropic's Bio-Research plugin lists three relevant parameters. The `--skip_trimming` parameter defaults to false and, when enabled, skips adapter trimming, which suits reads that were trimmed earlier. The `--skip_alignment` parameter also defaults to false, and enabling it gives pseudo-alignment only. The `--pseudo_aligner` parameter has no default, and the reference says to set it to `salmon` for pseudo-alignment only:

```bash
--pseudo_aligner salmon
```

Since both skip parameters are false unless changed, an ordinary run keeps adapter trimming and alignment. The full parameter list is at https://nf-co.re/rnaseq/3.22.2/parameters/.